**Q: My stop button interrupts the agent, but the receipt lists messages under `still_queued`. Can an interrupt drop those too? I'm on the TypeScript Agent SDK.**

It can when the Claude Code CLI supports `interrupt_cancel_queued_v1`. Look for that string in the `capabilities` array of the init message, `SDKSystemMessage`. Its presence means the `interrupt` control request honors `cancel_queued: true`. With that set, the messages that the `SDKControlInterruptResponse` receipt would have listed under `still_queued` are cancelled, and the receipt lists them under `cancelled` instead.

```typescript
if (message.type === "system" && message.subtype === "init") {
  const canCancelQueued =
    message.capabilities?.includes("interrupt_cancel_queued_v1") ?? false;
}
```

This capability requires Claude Code v2.1.219 or later, so test for it before you rely on `cancel_queued: true`.